Three teams at a concert-ticketing company each need to automate the setup of Claude project areas. The storefront is written in PHP, the payments service in Java and the gate-scanner backend in Go. Someone proposes hand-written HTTP wrappers so that nobody has to guess method names.

Wrappers aren't needed, because the Anthropic SDKs already expose the Admin API's workspace endpoints. A workspace separates projects, environments or teams within an organization. Only the spelling of the path varies by language:

| SDK language | Path |
|---|---|
| PHP | `$client->organization->workspaces` |
| Java, Rust | `client.organization().workspaces()` |
| Go, C# | `client.Organization.Workspaces` |
| Python and the remaining SDKs | `client.organization.workspaces` |

Java and Rust reach the endpoints through method calls, while Go and C# capitalize both names. Whichever language a team uses, the calls require Admin API credentials, and keys scoped to a single workspace don't work.